Two inputs start Zapier's process for drafting homepage concepts. One is the current homepage, which serves as a baseline, and the other is product marketing guidance specific to the project, addressing voice, positioning intent, and operating context. Custom skills, meaning reusable instructions that encode how the team writes and thinks about positioning, load them in. Further context, such as Glean searches and Slack threads, comes from internal tools through Zapier MCP. Head of Product Marketing Joe Stych connected these pieces, including a skill he built from PMM (product marketing) guidelines, to Claude Cowork.